`provider_config` in the example response of the Claude API's Create External Key endpoint shows four fields for an AWS KMS key: `kms_arn`, `type`, `region` and `role_arn`. The request supplied only `kms_arn` and `type`, so `region` was derived from the ARN as `us-east-1`. Although `role_arn` appears in the response, it is deprecated and ignored, and requests should leave it out.

```json
"provider_config": {
  "kms_arn": "arn:aws:kms:us-east-1:111122223333:key/abcd1234-5678-90ab-cdef-000011112222",
  "type": "aws",
  "region": "us-east-1",
  "role_arn": "arn:aws:iam::111122223333:role/anthropic-cmek"
}
```